# Postmortem: a Java schema class that exposed nothing to Claude structured outputs

**What happened.** A shipping service used structured outputs, the Claude API feature that returns JSON matching a schema, through the Claude Java SDK. The SDK derives that schema from a class passed to `outputConfig(Class<T>)`. After a cleanup commit, the call failed with a validation error on this class:

```java
import com.fasterxml.jackson.annotation.JsonIgnore;

static class Parcel {
    private String trackingCode;

    @JsonIgnore
    public String warehouseNote;
}
```

**Why it failed.** By default the SDK takes schema properties from `public` fields and `public` getter methods and skips everything non-`public`. `trackingCode` was `private` and had no getter. `warehouseNote` was `public`, but Jackson's `@JsonIgnore` removes a `public` field or getter from the schema. `Parcel` was left with zero properties, and every class needs at least one.

**Fixes considered.**

1. Add `public String getTrackingCode()`. The SDK names the property after the getter, which gives `"trackingCode"`.
2. Annotate the `private` field with Jackson's `@JsonProperty`, which includes a non-`public` field or getter in the schema. The same annotation is what a getter needs when its name is non-conventional.
3. Remove `@JsonIgnore`. The team rejected this option because the note is filled in by application code.

The team chose the getter.

**Related failures to watch for.** The error appears whenever no field or getter can produce a property. A class with no fields or getters triggers it, as does `@JsonIgnore` on all `public` members, or a class that relies on non-`public` members when none of them carries `@JsonProperty`. A field of a `Map` type is also a cause, because it produces an empty `"properties"` field.